Defaults on create and merges on update mean that what you sent for a Claude Managed Agents `environment_variable` vault credential may not spell out its final state. A create can omit the location setting entirely, and an update can name just one field. You don't have to work out the result by hand, because the API response reports both booleans, `header` and `body`, fully resolved every time. Read them from the returned `injection_location`.